While trimming follow-up requests in a spreadsheet analysis agent, an engineer removed everything that looked like setup: the instructions, the tool list, the MCP server entry and the `container` field. The assumption was that the server remembers all four.

Only two of those removals are right. The agent uses message threads, a Messages API beta (header `message-threads-2026-08-12`) that keeps the conversation on the server for a short time. `system` and `tools` go on the create request only. The API doesn't store MCP server URLs, MCP tokens or the container `id` in a thread, so `mcp_servers` and `container` have to be sent on every request that uses them.

The resent values must also stay consistent. `mcp_servers` is a fixed field, except for each server's authorization token, and so are the `skills` in `container`. Changing a fixed field returns a 400 `thread_fingerprint_mismatch`.